**Card: launcher started a different Claude Code version**

`Your organization's launcher started a different Claude Code version` is the card that Claude Desktop on 3P shows after it stops a Claude Code process that failed a check, and the card's details say which check failed. Before sending the first message to a release other than the one it passed, Claude Desktop checks that Claude Code received the `--settings` and `--managed-settings` options and that its usage analytics are off. A corporate launcher that runs its own Claude Code copy must therefore pass on every option and environment variable it receives.